Coaches on a swim-club training app open a page for one planning run and expect to see the files that go with that run. The developer had been keeping a hand-made table that matched file IDs to runs, and it kept drifting out of date.

Claude Managed Agents can answer the question directly. Each run is a session with an ID such as `sesn_abc123`, and the Ruby SDK's file listing can be scoped to it. Pass the session ID as `scope_id`, together with the `managed-agents-2026-04-01` beta in `betas`:

```ruby
files = client.beta.files.list(scope_id: "sesn_abc123", betas: ["managed-agents-2026-04-01"])
files.data.each { |f| puts f.id }
```

The method belongs to `client.beta.files`, and the parameter is named `scope_id`, not `session_id`. Each entry in `files.data` carries an `id` that `client.beta.files.download` accepts.